**Q: Why won't `stream, err := client.Beta.Sessions.Events.StreamEvents(ctx, sessionID, params)` compile? I thought every Anthropic Go SDK call returned a value and an error.**

`StreamEvents` returns a single value, so assigning it to two variables fails. This beta method of the Anthropic Go SDK streams a Managed Agents session's events through GET /v1/sessions/{session_id}/events/stream. Its only result is `*ssestream.Stream[anthropic.BetaManagedAgentsStreamSessionEventsUnion]`, with no second `error` return value.

```go
// params is an anthropic.BetaSessionEventStreamParams
stream := client.Beta.Sessions.Events.StreamEvents(ctx, sessionID, params)
```

The two other methods under `client.Beta.Sessions.Events`, `List` and `Send`, do return a result and an `error`, so the two-variable form is correct for them.